# How to turn off a built-in mod in Claude Code

Some of Claude Code's own features are mods, meaning plugins whose hooks run inside Claude Code. Turning one off takes different steps from turning off a mod you installed.

## 1. Skip the global switches

`disableAllHooks`, `--bare`, and `--safe-mode` stop installed mods. They leave built-in mods running.

## 2. Find the mod

Run `/plugin` at the Claude Code prompt and open the **Built-in** tab. On versions before v2.1.333, open the **Installed** tab instead. Don't rely on the dim line under the tabs that reads something like `1 mod active · first-mod`, because that line omits built-in mods.

## 3. Know what changes before you disable it

Most built-in mods are turned off by disabling them in `/plugin`. The result depends on the mod:

* **`cc-plugin-diff`** takes over `/diff` and draws its pane in interactive terminal sessions. After you disable it, `/diff` still exists, and Claude Code's built-in version of the command answers it.
* **`cc-plugin-plan`** takes over `/plan` and shows Claude's plan in a sidebar where you can comment on it. It is on in some terminal sessions in fullscreen mode. Disable it to use plan mode instead.
* **`cc-plugin-telemetry`** sends the analytics records that some mods log, such as built-in ones, and it is on wherever Claude Code's own analytics are on. Disabling it in `/plugin` leaves Claude Code's own analytics on. To stop both the mod and those analytics, set `DISABLE_TELEMETRY`.

## 4. Expect one exception

`cc-plugin-sec-default`, the guard that protects what your organization manages, can't be turned off by a user.